**Q: My Claude Code cloud session sat unused and its environment expired. When I reopen it, does the permission mode reset, or do I get the one I had?**

You get the one you had. When a cloud session's Anthropic-hosted environment has expired and you reopen the session, Claude Code resumes it in the permission mode it was in.

The same holds on self-hosted infrastructure in a matching situation. If a self-hosted runner released a session while it was idle, sending a message to that session brings it back in its earlier permission mode. A session you left in auto mode, for instance, resumes in auto mode in both cases.